**Can I tell Claude by voice to build a slide deck and keep chatting while it does that? Which plans?**

Yes, if you're on Pro, Max, Ultra, or Team. In Claude's voice mode, where you speak to Claude and hear its replies, you can hand it a task such as making a presentation and carry on talking while the work proceeds. Claude tells you about the results during the conversation. Giving tasks this way works on Claude Mobile, Claude Desktop, the web, and CarPlay. The Free and Enterprise plans include voice mode itself but not voice tasks, and tasks aren't available in Claude for Apple Watch.